A marketing manager asked Claude in Cowork to summarize a launch plan that a teammate had made and shared as an artifact. She had set the session to approve actions automatically, so she was surprised when Claude paused for her permission before opening it.

The pause is expected. The Claude Code 2.1.257 release (September 1, 2026) changed Cowork and claude.ai cloud sessions so that reading an artifact that isn't yours always asks you first. Auto mode, the permission mode that approves actions automatically, is no exception to this.

What triggers the question is ownership: the launch plan belongs to her teammate, not to her. To continue, she approves the read when asked. She should also expect the request when she leaves a Cowork or claude.ai cloud session working on other people's artifacts in auto mode.